**Renew once, then copy: Compose installs with several hosts**

When a Claude Enterprise MCP tunnel runs on more than one Docker Compose host, a single machine does the renewal and the others get a copy. That machine is the first host, and the procedure covers server certificates that the setup component issued. In the deployment directory there, start the `setup` service with its `renew-cert` command:

```bash
docker compose run --rm -T setup renew-cert --output=dir:/data --renew-before=720h
```

Finish by copying the renewed certificate to each added host.